**What signals that the grader has picked up the agent's work?**

Looking for the event name and payload. Claude Managed Agents, session with a rubric.

**Answer:** It is `span.outcome_evaluation_start`. Managed Agents (beta) emits it once the grader, which checks the artifact against your rubric, starts evaluating one iteration loop:

```json
{
  "type": "span.outcome_evaluation_start",
  "id": "sevt_01def...",
  "outcome_id": "outc_01a...",
  "iteration": 0,
  "processed_at": "2026-03-25T14:01:45Z"
}
```

Read `iteration` as a revision counter that begins at zero. A value of `0`, as above, is the first evaluation of the outcome. A value of `1` is the re-evaluation after the agent's first revision, and the count continues upward from there. To display a round number starting from one, add 1 to it.